**Q: I'm benchmarking several Claude models with the same request and never set effort. Are they all running at the same level?**

No, because the default for the effort parameter on the Claude API depends on the model:

| Default effort | Models |
| :---- | :---- |
| `high` | Claude Mythos 5, Claude Fable 5.2 |
| `medium` | Claude Opus 5.6, Claude Sonnet 5.6, Claude Haiku 5.5 |

Effort steers adaptive thinking, where the model decides how much to think. With effort omitted, a run of Claude Mythos 5 against Claude Sonnet 5.6 compares `high` with `medium`. Set the value explicitly if you want it matched across models. One more point for reading Anthropic's model comparison: when a model shows no default effort value, that model doesn't support the parameter.